At a logistics company on Claude Enterprise, the Primary Owner relays every escalation from her help desk technicians to Anthropic herself. She has considered making them Owners just so they can talk to a person. Designating support contacts solves this without the promotion.

On Enterprise plans, Primary Owners and Owners can designate support contacts: members who can reach human support without holding an Owner role. A designated contact gets the option to wait for a human when chatting with Fin, Anthropic's AI support bot. By default, Admins and Owners keep human support access. Fin handles conversations for other members, and if one needs escalation, a Primary Owner, Owner or designated support contact can reach out on that member's behalf. The Help Center article "Designate support contacts for human support" gives the configuration details.